Marta built a small custom subagent in Claude Code that only proofreads release text. Each time it runs, it also picks up her repository's CLAUDE.md instructions about build steps and code style, which have nothing to do with proofreading. Her workaround has been to rename the file before calling the agent.

She can stop doing that. Claude Code 2.1.271, released on September 14, 2026, added `omitClaudeMd`, which lets custom and plugin subagents run without the user, project and local CLAUDE.md files. Marta adds it to the agent's frontmatter. An agent defined on the command line takes it in the `--agents` JSON instead.

One exception remains: managed policy files still load. Whatever her organization delivers through those files still reaches the proofreading subagent even with `omitClaudeMd` in place.